# Four mistaken beliefs about Enterprise Frontier Safeguards

Enterprise Frontier Safeguards (EFS) is a beta form of Zero Data Retention (ZDR) in which Sealed Safety Data is written to storage that the customer owns. Each belief below misjudges how far it reaches.

**"Our prompts are stored encrypted, so the workspace is on EFS."**
Encryption is not the test. If the workspace uses Anthropic-managed storage, Anthropic holds encrypted copies of its prompts and responses, and for that reason the workspace is not on EFS.

**"EFS only touches models that require data retention."**
On Claude Platform, the setting belongs to the workspace. Once EFS is enabled there, it applies to each request to each model, including models with no data retention requirement. A single workspace cannot run some models with EFS and others without it. Dividing traffic takes separate workspaces, chosen by API key or workspace ID.

**"Turning EFS on also brings last month's traffic under it."**
EFS looks forward only. It starts to apply when the setup takes effect, and earlier data stays wherever it was written until it expires.

**"A Claude Managed Agents session in an EFS workspace is ZDR."**
Support for Claude Managed Agents is partial. Sessions can run in some EFS workspaces, and an organization should check whether its workspace is among them. Sessions are not eligible for ZDR even there: Anthropic stores the data of every session, prompts and responses included, and EFS does not cover it.